**What to call the expandable box**

A designer and a developer disagree over a label in their genealogy research app, which runs on `claude-opus-4-8` through the Claude API. Beneath each suggested family link sits an expandable box holding the text of Claude's thinking block. The designer wants to title it "Full transcript of the AI's thoughts."

"Summary of reasoning" is the accurate title. Thinking is the work Claude does before it answers, and the text in a thinking block is a summary of it. A different model writes that summary from Claude's full thinking and keeps the key ideas. Changing the `display` setting won't turn the box into a transcript, because no `display` value returns the raw thinking. For the rare case where a team does need the raw thinking, the route is to contact Anthropic sales at sales@anthropic.com.